**Q: I've ended up with both a Microsoft Foundry API key and an Entra ID token available to `ant`. Which one wins? And can I pipe either in rather than exporting it?**

Piping works for both. The `ant` CLI reads a Foundry key from standard input with `--foundry-api-key-stdin`, and a Foundry access token with `--foundry-auth-token-stdin`.

When a key and a token are both set, the outcome depends on where they came from. If one was piped in, the piped one is used. If both come from the environment, meaning `ANTHROPIC_FOUNDRY_API_KEY` and `ANTHROPIC_FOUNDRY_AUTH_TOKEN` are both exported, the token is used and the CLI prints a note. Claude Code makes the same choice in that case. So to use the key while a token is exported, pipe the key to `--foundry-api-key-stdin`.